**Q: Is there a stated philosophy behind the notebooks in Anthropic's claude-cookbooks repo, or are they just collections of code samples?**

There is one. The cookbook-audit skill in the anthropics/claude-cookbooks repository, a set of instructions for reviewing and scoring cookbook notebooks against a rubric, names the content philosophy "Action + Understanding". Under that heading, it describes Anthropic Cookbooks as primarily action-oriented, with understanding incorporated strategically, and it says the approach is informed by the Diataxis framework. Action comes first: a cookbook shows users how to accomplish specific tasks with working code. Understanding is added on purpose, so that users learn why an approach works and can carry the pattern beyond the single example in the notebook.